**I connected Zoom to Claude through the Zoom plugin, but I want good meeting search and transcripts. Does anything need to be switched on in Zoom itself?**

Yes, two Zoom AI Companion features: Smart Recording and Meeting Summary. The Zoom plugin is a partner-built Claude plugin in Anthropic's knowledge-work-plugins repository, and it bundles a connector to the Zoom MCP (Model Context Protocol) server. Its OAuth setup guide calls Smart Recording and Meeting Summary feature prerequisites for three things: useful semantic meeting search, meeting assets, and transcript-rich recording content. The guide treats enabling them as a step of its own, separate from creating the OAuth app and exchanging tokens.